**Linking can succeed for organizations that can't yet be billed**

Completing the OAuth link says little about how a customer pays. In Claude Platform OAuth linked billing (beta), some organizations billed through a cloud marketplace get through linking although they're ineligible, because eligibility requires paying Anthropic directly. New organizations also get through before setting up billing, which is solved by buying credits and sending the request again. App developers have no view of an organization's status and must ask the customer about its payment arrangement for Claude API usage. Requests billed to either kind return `403 user_profile_not_billable`.